An internal dashboard at a drone-photography company is meant to handle all organization housekeeping for its Claude account on AWS. The developer needs to know which tabs can be backed by API calls.

Organization-level management belongs to the Admin API, and Claude Platform on AWS offers only four of its route groups:

```text
Workspaces                 /v1/organizations/workspaces
External keys              /v1/organizations/external_keys
Telemetry destinations     /v1/organizations/telemetry_destinations
Usage and Cost Analytics   /v1/organizations/analytics/usage
                           /v1/organizations/analytics/cost
```

Tabs for those four areas can call the API. Any other Admin API route is unavailable on this platform, and the gateway denies it.

The workspace tab may not need building at all. Staff can create, update or archive workspaces in the AWS Console. They can do the same in the Claude Console, provided they hold the Admin role.